At a costume-hire warehouse, the prompt writer and the backend engineer agree on a goal: after each group of clicks and keystrokes in the desktop rental system, Claude should have an up-to-date view of the screen. They disagree about whose job it is.

Either can do it. With Claude's computer use tool (`computer_toolset_20260801`), a group of actions returned in one response is called a batch action, and two approaches deliver the current screen afterward.

The prompt writer can state in the system prompt that Claude should end every batch with a screenshot. The application then answers that `screenshot` call with an image.

The engineer can work in code. When a batch doesn't end with `screenshot`, the application captures one itself and adds it as an extra `image` block on the batch's last `tool_result`. This saves the round trip of waiting for Claude to ask.